**`Bundled MCP server "<name>" was not started: it needs configuration`**

`Bundled MCP server "<name>" was not started: it needs configuration` is a Claude Code message about a plugin that includes an MCP server as an MCPB bundle declaring `user_config`. Either a required setting has no saved value yet, or a saved value fails the bundle's own validation. Claude Code skips starting that server, and the rest of the plugin works. Before v2.1.285, the server was skipped without this line being shown.